Two retired nurses want to visit the coast sometime this year. They have no fixed dates, they have a ceiling on what they will spend, and once they choose a flight they want to sit next to each other.

Alerts in the SlickTrip plugin for Claude fit these wishes. An alert can follow a specific fare, a hotel stay, a seat, or a row with two seats together. It can also follow a bucket list, which covers a route or a place with flexible dates and a price the traveler is willing to pay.

The nurses can start with a bucket list for the place and their price. After picking a flight, they can add an alert for a row with two seats together. Once an alert is set, SlickTrip keeps checking on its own.